The Revolut X plugin for Claude gives Claude read access to live market data. Its listing in the Claude marketplace names five kinds: the market catalog, tickers, candles, order-book depth and public trades. This market data sits alongside the plugin's account lookups, which cover the signed-in user's exchange balances and orders.